# Questions and answers: what a telemetry destination exports, and for which workspaces

These answers concern two activities in Claude's Compliance API feed (`GET /v1/compliance/activities`): `platform_telemetry_destination_created` and `platform_telemetry_destination_updated`.

**Does the creation event show whether spans include message text?**
Yes, through `traces.content_mode`. With `"content"`, exported spans carry message and tool content in addition to metadata; the other value is `"metadata_only"`. The neighboring `traces.enabled` flag tells whether the destination receives traces at all.

**Why is `max_content_bytes` missing from some events?**
That optional field in `traces` caps how many bytes of content a single exported span keeps. It is omitted when the destination has no bound of its own, leaving Anthropic's maximum as the only limit.

**Can the covered workspaces be read from the creation event?**
Only the kind of scope can. `workspaces.type` is `"all"` for every workspace of the organization, `"include"` for the listed workspaces, or `"exclude"` for every workspace but the listed ones. The individual workspaces placed on the list by that request are logged separately as workspace_added activities.

**If the content mode or scope type changes later, are the old values kept?**
They are. An update event records previous and current values for the content mode and the workspaces type, and for the endpoint URL and traces URL. An excerpt might read:

```json
"updated_fields": ["traces"],
"updates": [
  { "type": "traces_content_mode",
    "previous_value": "metadata_only",
    "current_value": "content" }
]
```

No other setting gets before and after values. `updated_fields` merely names what changed, using `"traces"` for any traces setting and entries such as `"endpoint_url"`, `"headers"` or `"state"`.

**Will a header change reveal the headers?**
No. The event can list `"headers"` as changed, but it never includes header names or values.